**Email actions on `ListenerContext`**

`ListenerContext` is the object through which a listener (event-driven TypeScript script) acts in the email-agent demo of Anthropic's claude-agent-sdk-demos repository. It provides seven async email actions, and each returns `Promise<void>`. All take an `emailId`, and the two label methods also take a `label`. The demo's client-tracking example supplies `email.messageId` as the `emailId`.

```typescript
archiveEmail(emailId: string): Promise<void>;
starEmail(emailId: string): Promise<void>;
unstarEmail(emailId: string): Promise<void>;
markAsRead(emailId: string): Promise<void>;
markAsUnread(emailId: string): Promise<void>;
addLabel(emailId: string, label: string): Promise<void>;
removeLabel(emailId: string, label: string): Promise<void>;
```